**The `ui.pointer` event**

`ui.pointer` is the event a Claude Code mod receives for clicks on its backdrop in the Desktop app's Code tab. It arrives only when the mod has set the theme and the click lands on a part of the backdrop the app doesn't cover. At most two clicks a second are sent, and the app drops any beyond that. The usual handler updates state and asks for a redraw so a `Shader` element (Claude Code v2.1.326 or later) gets the new value.

```javascript
on('ui.pointer', async ($, e, next) => {
  warm = 1 - warm
  $.ui.invalidate('ui.render')
  return next(e)
})
```